Reading through the JSON for a freshly claimed job, a developer of a running-coach app sees a field called `secret` and wonders whether to generate it, store it, or ignore it. The agent is also meant to remember each runner's training history.

In Claude Managed Agents (beta), a claimed work item for a self-hosted sandbox can carry this value, named `Secret` in C# and Go. Anthropic issues it for that session, so the app generates nothing. It has two uses: the worker that runs the session authenticates with it, and the worker needs it to mount memory stores, where the training notes would live.

When the app's own code launches the sandbox, it forwards the value, for example as `ANTHROPIC_WORK_SECRET` in the sandbox's environment. Two rules apply. The secret goes only into the sandbox that serves that session, and it is never written to a log.